Why does the name `str_replace_based_edit_tool` refer to one of the tool's own commands? Claude's text editor tool, which views, creates and edits files, has an architecture based on its `str_replace` text replacement command. On April 29, 2025, the tool was renamed so that its name would express that design. The version that carried the renaming was the Claude 4 release, `text_editor_20250429`.